Text matching is a group of three Slack search modifiers in the slack-search skill, which sits in the partner-built Slack plugin of the GitHub repository anthropics/knowledge-work-plugins. Double quotation marks, as in `"exact phrase"`, match an exact phrase. A minus sign in front of a term, as in `-word`, excludes messages containing that word. An asterisk, as in `wild*`, performs wildcard matching, on the condition that a minimum of 3 characters come before the `*`.